An IT lead at an architecture firm rolled Claude Desktop out to forty new workstations. The next morning she saw token use at the firm's model provider from people who said they had only opened the app and followed its prompts. She looked for a switch to stop it.

The cause was the first-run experience. For third-party (3P) deployments, Claude Desktop v20.3155.1 (2026-12-24) added a question for people who open Claude for the first time on a computer: what kind of work do they do? If the administrator set up a connector, a plugin, or a marketplace, a guided setup then runs as the person's first task, and that task uses tokens at the model provider. Her firm had a plugin configured, so the condition applied. No setting turns this off.